**Q: We want live captions, a live stream and smaller side sessions in our app built on the Zoom Video SDK for Web. Which objects handle those?**

Three feature clients cover them, each fetched from `client`, the `VideoClient`, according to the Zoom plugin's navigation guide. For captions, `client.getLiveTranscriptionClient()` offers `startLiveTranscription()`, `stopLiveTranscription()`, `enableReceivingCaption(enable)` and `setSpokenLanguage(language)`. For streaming, `client.getLiveStreamClient()` offers `startLiveStream(url, key)` and `stopLiveStream()`. The side sessions are called subsessions, and `client.getSubsessionClient()` offers `createSubsessions(names)`, `openSubsessions(rooms)`, `closeAllSubsessions()`, `broadcast(message)` and `getSubsessionList()`. That last method returns `Subsession[]`, while the others named here return `ExecutedResult`.